**Comparing the Three Layers of TreppMCP**

Trepp presents its TreppMCP connector as one gateway to three layers, named data, knowledge and analytics. According to Trepp, lenders, investors, servicers, rating agencies and regulators rely on this same intelligence. The layers differ in what they contain and in how an AI uses them.

| Layer | What it contains | What it is for |
|---|---|---|
| Data | Detail on financials, occupancy, leases, loan terms, servicing and watchlist status, collateral exposure and bonds | Drilling into specifics |
| Knowledge | Trepp's research, market commentary and methodology | Interpreting data the way the market does, in Trepp's words |
| Analytics | Benchmarking, comparables, market aggregates, risk and performance measures, cash flow analysis | Building analytical workflows |

A question about a building's occupancy, a loan's terms or its watchlist status belongs to the data layer, which also reaches down to bond-level detail.

A question about what the numbers mean belongs to the knowledge layer. Trepp says this material supplies context and lets an AI point back to the perspective that Trepp has published.

A request to benchmark, find comparables or analyze cash flow belongs to the analytics layer. Its form of delivery sets it apart from a fixed document: Trepp exposes the analytics as callable capabilities rather than static reports, so that an agent can invoke them and combine them into an analytical workflow.